**Q: I assumed `/skill-creator` is only for writing new skills. In the single-agent-loop-kit, is that all it's used for?**

That is only half of it. The upkeep step of Anthropic's single-agent-loop-kit gives `/skill-creator` two jobs. One is drafting new skills, as you assumed. The other is auditing the skills you already have, where it looks for descriptions that are vague or that overlap with one another. It appears in the kit's list of habits for a healthy skill library next to `/skill-doctor`, which answers a different question: how much context each skill costs and how often it gets used.